Two Claude API errors open with the same sentence about `"thinking.type.disabled"` being unsupported, and their endings tell them apart. One goes on to recommend `"thinking.type.adaptive"` with `"output_config.effort"` set to `"low"`. The other reads in full: `"thinking.type.disabled" is not supported for this model. Thinking defaults to adaptive mode when not specified; use "thinking.type.enabled" with "budget_tokens" for extended thinking.` In both cases the model always thinks, and omitting `thinking` while lowering effort fixes the request. The version that mentions `budget_tokens` comes from Claude Mythos Preview.